# The Claude Platform on AWS client in each SDK language

Anthropic's client SDKs include a dedicated client for Claude Platform on AWS, currently in beta. It takes over three jobs: signing requests with AWS Signature Version 4 (SigV4), deriving the base URL from the AWS region, and sending the `anthropic-workspace-id` header that identifies the target workspace.

| Language | Client | Install |
| --- | --- | --- |
| Python | `AnthropicAWS` | `pip install -U "anthropic[aws]"` |
| TypeScript | `AnthropicAws` | `npm install @anthropic-ai/aws-sdk` |
| C# | `AnthropicAwsClient` | `dotnet add package Anthropic.Aws` |
| Go | `anthropicaws.NewClient()` | `go get github.com/anthropics/anthropic-sdk-go/v2/aws` |
| PHP | `Anthropic\Aws\Client` | `composer require anthropic-ai/sdk aws/aws-sdk-php` |
| Ruby | `Anthropic::AWSClient` | `gem install anthropic aws-sdk-core` |
| Java | `AwsBackend` | two dependencies, below |
| Rust | `aws::Client` | two commands, below |

Capitalization differs between languages. Python writes `AnthropicAWS` with three capitals at the end, and TypeScript writes `AnthropicAws`.

Java projects declare the core SDK and the AWS artifact together, through Gradle or Maven. In Gradle:

```kotlin
implementation("com.anthropic:anthropic-java:3.27.0")
implementation("com.anthropic:anthropic-java-aws:3.27.0")
```

Rust projects enable the `aws` feature on the `anthropic` crate and add `tokio` with two features:

```bash
cargo add anthropic --features aws
cargo add tokio --features macros,rt-multi-thread
```

PHP and Ruby each install an AWS library beside the Anthropic package: `aws/aws-sdk-php` for PHP and `aws-sdk-core` for Ruby.